After a one-line configuration change, the nightly digest of a bird-identification app lost its "reasoning hints" column. Identifications still arrive from `claude-sonnet-4-6`, but every hint is empty.

The edited line was the `model` field of the Claude API advisor tool (beta `advisor-tool-2026-03-01`), which names the stronger model that the request's model consults. It moved from Claude Opus 4.8 to Claude Opus 5.6:

```json
{"type": "advisor_20260301", "name": "advisor", "model": "claude-opus-5-6"}
```

Claude Opus 4.8 returns `advisor_result` content with plaintext in `text`. Claude Opus 5.6 returns `advisor_redacted_result`, with the advice under `encrypted_content`. Code that reads `.text` unconditionally therefore gets nothing back. The encrypted payload cannot be read by the app, only replayed in later turns.

The fix is to check the type of the `advisor_tool_result` block's `content` before reading `text`. If the column matters, new conversations can use `claude-opus-4-8` again, a pairing that `claude-sonnet-4-6` accepts.